**Least privilege for a script that just lists what's on a Claude Tag Bundle?**

Give it an Enterprise Admin API key with the `read:claude_tag` scope, and put the key in `ANTHROPIC_API_KEY`. That scope covers reading, which is all that an audit of a Bundle's credentials involves. These credentials are the stored secrets that Claude uses to call outside services from Slack.

The other scope, `write:claude_tag`, is needed to make changes, such as adding a credential, rotating its secret or deleting it. A script that only lists and reports can go without it. If you later extend the script to remove old credentials, its key will need `write:claude_tag` at that point. Both scopes belong to the Claude Tag API, which is a beta available to Claude Enterprise organizations only.